**Can I bring back an environment key that vanished in a restore? We run our own workers against self-hosted Claude Managed Agents, and their key was made after the backup.**

That key is gone. An environment key is what workers authenticate with, and a restored database holds only the keys that existed when the backup was taken. The fix is to issue a new one and give it to your workers.

With the restored server running and reachable on port 8400, run `mint-key` from the old archive's top directory. Pipe in your API key and pass the environment's ID as `-env`:

```bash
echo "$ANTHROPIC_API_KEY" | ./cma-server-admin mint-key \
  -base-url http://127.0.0.1:8400 -env env_01595EKxaaTTGwwY3kyXdtbs -key-file -
```

Run `list-keys` beforehand to confirm which of your workers' keys are missing.